Wrapper docs, package artifacts and API references can contradict one another when a team delivers the same Zoom Meeting SDK capability on Android, iOS, macOS and Unreal. Keeping track of those contradictions is the fifth and final step in the typical flow that the partner-built Zoom plugin for Claude gives under the title "Native Meeting SDK Multi-Platform Delivery."